A security reviewer worries that if some scanning agents drop out partway through, the final report might still read as if everything was examined. The Claude Security plugin for Claude Code has rules for this case, which applies when `coverage.researchersReturned` is below `coverage.researchersDispatched`. Researchers are the agents sent to read code, and a reading is what each was sent to read. The report spec requires `CLAUDE-SECURITY-RESULTS.md` to say how many researchers did not return and that their reading is missing from the scan. Each entry of `coverage.lostResearchers` is named by its reading with its recorded reason quoted, and no other explanation is given. With more than 10 entries, they are grouped by reason, each group listing what its researchers were sent to read. Wherever the report says what the research covered, including What was verified, it credits only readings in `coverage.returnedReadings`.